Priya runs finance operations at a logistics firm. Whenever someone joins her team, she sends them four separate things to set up in Claude: a set of written instructions for filing expenses, a link to the finance system's server, a monthly summary prompt, and a helper agent. New hires usually miss one of them.

A Claude plugin solves this. A plugin is a folder that packages skills, MCP connectors, commands, and agents, in any combination, so that people add them together in one step. Priya doesn't need every kind of component; she includes only the ones her team uses.

The folder has a manifest at `.claude-plugin/plugin.json`, and the component directories sit beside `.claude-plugin/`:

```
expense-reports/
  .claude-plugin/plugin.json
  skills/
  commands/
  .mcp.json
```

The manifest is the JSON file that identifies the plugin to every Claude app and to Anthropic's directory.